Before Claude Cowork can build a prototype from local files, it needs them gathered in one place: the spec or flow description, an export of the component library, the design tokens and some sample content. Files such as `invite-flow-spec.docx`, `tokens.json` and `design-system.css` are typical. Once they sit together on your machine and Cowork is pointed at them, that location is the working folder. The finished HTML prototype appears there too, inside a subfolder.